Structured outputs, a feature that rolled out while Freedom Forever was building on Claude Agent SDK, replaced code that the solar installer had written itself. Rob Richardson, VP of Product, said: "When structured outputs rolled out, we stripped out our custom workarounds and just turned it on." Claude Code, Anthropic's command-line tool for agentic coding, also played a part at the company: much of Freedom Forever's internal tooling, benchmarks and reporting infrastructure was built with it.